Claude Admin is the display name of `roles/claude.admin`, a predefined IAM role for Claude Models on Google Cloud (Anthropic managed). It carries everything in `roles/claude.user`, meaning all permissions on workspace resources, and extends that set with the permissions checked on the Anthropic organization. Examples of the organization-level additions are `externalKeys.*` and `usageAnalytics.list`.